**Q: In a before-tool hook, what are my options? And does returning an empty object approve the call?**

An empty object is not an approval. When a Claude Agent SDK `PreToolUse` callback returns `{}`, it makes no decision and the normal permission flow applies. To decide, return `hookSpecificOutput`, which holds `permissionDecision` (`"allow"`, `"deny"`, `"ask"` or `"defer"`), `permissionDecisionReason`, and `updatedInput` for modifying the tool's input.

This Python callback, intended for a `"Write|Edit"` matcher, denies `.env` changes and stays neutral otherwise:

```python
async def protect_env_files(input_data, tool_use_id, context):
    file_path = input_data["tool_input"].get("file_path", "")
    if file_path.split("/")[-1].lower() == ".env":
        return {
            "hookSpecificOutput": {
                "hookEventName": input_data["hook_event_name"],
                "permissionDecision": "deny",
                "permissionDecisionReason": "Cannot modify .env files",
            }
        }
    return {}
```